Sofia, a DataHub administrator, has been asking Claude about datasets and their dependencies through the DataHub Skills plugin from the Claude marketplace. A curious colleague asks her which part of the plugin actually performs the lookups in the catalog, and she wants to give an accurate answer.

That part is the `metadata-searcher` agent. It executes DataHub search, browse and lineage operations, retrieves entity metadata (the information recorded about items in the catalog), and returns structured results. Two skills rely on it: `datahub-search` and `datahub-lineage` use the agent to delegate catalog queries. Lineage here refers to data dependencies and how data flows between systems. Sofia can tell her colleague that those two skills hand their catalog queries to `metadata-searcher`, which runs them and sends back structured results.